**From JSON Schema to cached grammar: a cause-and-effect account of Claude strict tool use**

A tool definition sent to the Claude API carries an `input_schema`, a JSON Schema describing the arguments the tool accepts. Adding `strict: true` to that definition turns on strict tool use, which makes Claude's tool inputs follow the schema. Three steps link this flag to a compliance rule.

First comes compilation. The API converts the strict tool's `input_schema` into a grammar, using the compilation pipeline that also serves structured outputs, the feature that returns validated JSON responses.

Second comes storage. The compiled schema goes into a cache held apart from message content, which means the prompts and responses of the conversation. Its stay there is temporary: up to 24 hours after the schema was last used.

Third comes the consequence. Cached schemas do not get the protections for protected health information (PHI) that prompts and responses get. Whatever is written into the schema travels with it into that cache, and this includes literal values. Consider one property from a flight search tool:

```python
"passengers": {
    "type": "integer",
    "enum": [1, 2, 3, 4, 5, 6, 7, 8, 9, 10],
}
```

The ten integers in this `enum` are part of the definition, so they are part of what gets compiled and cached. Passenger counts raise no issue, but an `enum` list or a `const` value must never hold PHI, since both end up in the cached schema.

These steps explain the condition on the feature's HIPAA status. Strict tool use is HIPAA eligible, provided that tool schema definitions contain no PHI at all.